Admins who need to announce the merger of chat and Cowork in Claude Enterprise, and phase it in group by group, can start from ready-made text. Each piece has bracketed blanks to complete and goes out signed by the admin. Three configurations can't get this unified Claude experience yet: customer-managed encryption keys, the HIPAA-ready configuration, and zero data retention for Claude Code. Organizations using any of them fall outside the material, which is called the end-user rollout kit and is hosted on Claude Academy.